**I've shipped software for years, and my assumption is that Anthropic's startup playbook just cheers on AI-written code and skips the technical debt problem. Fair?**

No, technical debt is one of its listed topics. Anthropic's "The founder's playbook: Building an AI-native startup," dated May 14, 2026, shares practices in three areas: architecture, scope, and security. Their stated purpose is to keep AI-generated MVP (minimum viable product) codebases from accruing technical debt. The playbook also addresses a second risk, which is misreading early enthusiasm. For that, Anthropic includes a measurement framework for distinguishing genuine product-market fit from early hype.